The Braze connector for Claude lists three tools for campaigns, one of the 16 categories of Braze tools that it covers:

```
get_campaign_list
get_campaign_details
get_campaign_dataseries
```

The last name writes "dataseries" as one word, unlike the connector's canvas tool `get_canvas_data_series`. Campaigns are not among the areas named in the connector's limited write support.